Could a translation agency's model gateway block junior staff from an expensive agent by checking who started the session? Its developer notices that a self-hosted Claude Managed Agents server can put the creator in request headers, through entries in `inference.headers` like these, with header names chosen by the agency:

```yaml
x-creator: { from: creator_subject }
x-creator-idp: { from: creator_issuer }
```

`creator_subject` yields the session creator's single sign-on subject, and `creator_issuer` yields the `issuer_url` of that person's identity provider. Sessions created with the server API key get `server` and `cma`.

These two sources exist for metering at your own model gateway, not for granting access, so the blocking plan doesn't fit, while per-translator usage totals do. The server leaves both out of calls to an inference provider's own hostname. Since a subject can be an email address, the gateway should strip both headers before it forwards a call.